**How do I tell Inference hooks events apart, and is it safe to throw an error on any kind I don't know?**

Branch on the top-level `type` field of the JSON body. Inference hooks, available only to Claude Enterprise organizations, have three hook events: `"prompt"`, `"tool_call"`, and `"file"`. Each request of one of these kinds is called a frame.

Throwing on an unknown kind is the wrong design. Your AI security server should handle an unrecognized `type` value gracefully, so give the dispatcher a default branch.

Avoid the opposite assumption too. An organization can receive some frames and not others, so logic that depends on seeing all three kinds, such as waiting for a `"tool_call"` frame after each `"prompt"` frame, can't be relied on.